**If I just let the attestation expire, will the comment refusal disappear with it?**

No, waiting it out doesn't work. On the Security posture page in claude.ai, the arrival of an attestation's end date does not end a comment-related refusal.

Here is what does happen. A refused renewal leaves the end date where it was, so the date arrives even while you are waiting for an answer from your Anthropic account team. The attestation ends on that date. Anthropic keeps storing the ended attestation together with its comment, so expiry does not cost you the comment in the way clearing would. You end up with an ended attestation and the same refusal. This is true for a comment your organization cannot see and for one that couldn't be loaded.